**Is schema support only an Opus, Sonnet and Haiku thing?**

*My config has `claude-fable-5-1` for one job and `claude-mythos-5` for another. I assumed neither could follow a JSON schema, so I was about to swap them out.*

Keep them. Both support structured outputs, the Claude Platform feature in which you send a JSON schema with the request and Claude's response follows it. Support covers these models in the two families:

- Mythos: `claude-mythos-preview`, `claude-mythos-5`, `claude-mythos-5-1` and `claude-mythos-5-2`
- Fable: `claude-fable-5`, `claude-fable-5-1` and `claude-fable-5-2`

That makes four Mythos IDs and three Fable IDs. If you later move those jobs to `claude-fable-5-2` or `claude-mythos-5-2`, structured outputs are supported there too.